**Is there a web UI for a self-hosted Claude Managed Agents server, or do I have to script everything?**

There is one. A self-hosted Claude Managed Agents server serves a webpage, called the console, at the same address as its API. If your applications call `https://cma.example.com`, the console is at `https://cma.example.com/`.

From a browser, you can create agents and run sessions there. You can also manage environments, credential vaults, memory stores, and skills. None of this needs an SDK or a CLI, so you can do that work without writing code. The server serves the console by default, although an administrator has to set up sign-in before people can log in.